How many plugin marketplaces can one person add in Cowork? The answer is 25, and each of those added marketplaces can carry 1,000 plugins. Size is capped as well, with 512 MB allowed for the archive of a marketplace's repository. These three values are Cowork's default marketplace limits.